**Q: Building a test matrix for model switching with replayed thinking. Which combinations should I expect to come back as errors?**

None of the switch cases should, as of 2026-09-03. With `thinking` blocks replayed on the Claude API (preserved thinking), these four all return 200:

- an upgrade to a newer model
- a downgrade to an older model
- a round trip, out to another model and back
- a downgrade combined with an edit to the conversation

The status is the same whether `prefix_mismatch_behavior` is `"error"` or `"drop_block"`. A 200 doesn't prove that the earlier reasoning was used, though: Claude Opus 5 and Claude Fable 5 can't read Claude Fable 5.1 blocks, so the API leaves them out of that call. Anthropic's Preserved thinking page carries the current rule.